Lukas develops conference software, and an event organiser has asked him for a tile that always shows the sign language interpreter, no matter who else is speaking in the Zoom call.

The Zoom Meeting SDK for Windows covers this in Custom UI mode, in which the app provides its own meeting window. A normal element (`VideoRenderElement_NORMAL`) is a render slot that shows one specific participant's video, and it must be bound to that person with `Subscribe(userId)`. The partner-built Zoom plugin in anthropics/knowledge-work-plugins gives this code, with `pContainer` as the video container:

```cpp
IVideoRenderElement* pElement = nullptr;
pContainer->CreateVideoElement(&pElement, VideoRenderElement_NORMAL);
INormalVideoRenderElement* pNormal = dynamic_cast<INormalVideoRenderElement*>(pElement);
pNormal->Subscribe(userId);
pNormal->SetResolution(VideoRenderResolution_360p);
pNormal->SetPos(rect);
pNormal->Show();
```

Lukas casts the new element to `INormalVideoRenderElement*` and subscribes it to the interpreter's user ID. He then chooses a resolution with `SetResolution()`, here 360p, places the tile with `SetPos(rect)`, and makes it visible with `Show()`.